**Q: Our monorepo has around 900 files, a payments module and a public API. Which subagents would the claude-automation-recommender skill point us to?**

All three features match entries in the subagent table of the claude-automation-recommender skill, which ships in the claude-code-setup plugin. Subagents are specialized reviewers or analyzers that run in parallel. A large codebase, defined as more than 500 files, maps to code-reviewer for parallel code review. Auth or payments code maps to security-reviewer for security audits. An API project maps to api-documenter for OpenAPI generation. A general report carries only the 1-2 most valuable subagents for the codebase, so you would need to ask about subagents specifically to see all three together.